# Briefing for Patent Counsel: What a Patent Triage Contains

**Subject:** Patent mode output of `/ip-legal:infringement-triage`, from the ip-legal plugin in Anthropic's claude-for-legal repository

**What arrives.** For a utility patent, the output has four parts: claim charts, element flags, defense flags, and routing to patent counsel. Readers who know the plugin's `fto-triage` (freedom-to-operate) skill will recognize the layout, because the format is the same with "accused product" put in place of "own product."

**Invalidity flags.** Claude is instructed to raise these defenses without giving an opinion on any of them:

- § 101 subject-matter eligibility (*Alice* / *Mayo*)
- § 102 anticipation
- § 103 obviousness
- § 112 written description, enablement and definiteness

Any known prior art, known prosecution history and known IPR or PGR outcomes are flagged in the same way.

**Unenforceability flags.** Three further defenses can appear, namely inequitable conduct, prosecution laches, and assignor / licensee estoppel. The skill designates every one of them attorney-only.

**Limits of the chart.** The triage's claim chart maps each independent claim to the accused product, and its purpose is a first pass that shows where the mappings are strongest and weakest. A detailed element-by-element chart suitable for infringement or invalidity contentions comes from a different command:

```
/litigation-legal:claim-chart
```

That litigation skill builds the full chart with pin cites, claim construction flags, dependent claims, and the verification workflow that contentions require.

**Status of the document.** The memo is a triage and not a finding of infringement or non-infringement. The skill never concludes, and where something is uncertain it flags the point and leaves the decision to the attorney.